A Pro, Max, Ultra, Team, or Enterprise subscription to Claude can't be connected to a third-party app to pay for that app's Claude usage through linked billing. The same is true for an organization whose access to Claude comes from a cloud provider like Bedrock, Vertex AI, or Foundry, and for a Claude Console organization paying via the AWS, Google Cloud, or Azure marketplace. Linked billing, which is in beta, requires a Console organization that is billed directly by Anthropic.